Feedback that states both the expected result and the reason for it is easy for an agent to absorb later. A maintainer at Warp gave feedback of this kind directly on a sample GitHub issue, in the company's demonstration of its triage agent, after the agent's inner skill left off a label. The missing label was "ready to spec," which tells contributors they can begin product and technical specs for the issue.